To obtain a client ID and client secret for use with the Zoom MCP server, a developer first builds an app in Zoom's marketplace. The app type is General app, configured for user-level OAuth, and it needs a redirect URL that points to the client or to a local test environment. The menu path starts at marketplace.zoom.us and goes through Develop and then Build App. These instructions come from the OAuth setup guide in the Zoom plugin, a partner-built plugin in Anthropic's knowledge-work-plugins repository.